# Decision guide: where an Azure workload gets its Entra token for the Claude API

Workload Identity Federation (WIF) requires an Azure workload to obtain a Microsoft Entra ID token before exchanging it for an Anthropic access token. The hosting platform decides how the Entra token is obtained.

| Your workload runs on | Identity type | Token endpoint |
| --- | --- | --- |
| VM, VM Scale Set | Managed identity | Azure Instance Metadata Service (IMDS) |
| App Service, Functions, Container Apps | Managed identity | URL held in `IDENTITY_ENDPOINT` |
| Azure Kubernetes Service (AKS) | Entra Workload Identity | A separate path with its own setup |

**On a VM or VM Scale Set,** call `http://169.254.169.254/metadata/identity/oauth2/token`, send the header `Metadata: true`, and use `api-version=2018-02-01`.

**On App Service, Functions, or Container Apps,** IMDS cannot be reached. Read the URL from the `IDENTITY_ENDPOINT` environment variable, copy the value of `IDENTITY_HEADER` into a header named `X-IDENTITY-HEADER`, and use `api-version=2019-08-01`.

**System-assigned or user-assigned?** Either kind of managed identity works. Record its **Object (principal) ID**, the GUID that appears as both `sub` and `oid` in the token and that the Anthropic federation rule matches. The resource's **Identity** page shows it. For a user-assigned identity, look on that identity resource's **Overview** page. A managed identity exists in Entra as a service principal only, so it has no app registration to look up.

**Should the request name an identity?** Azure recommends always adding `client_id=<IDENTITY_CLIENT_ID>`. A resource with several user-assigned identities needs it to select one. Omit it, and an enabled system-assigned identity is silently used, whose token then fails the rule's `oid` match. Where no system-assigned identity is enabled, attaching a second user-assigned identity makes the request fail outright.

Whichever row applies, including AKS, the token shown to Anthropic holds the tenant's own Entra issuer and the managed identity's object ID.